# Pull request description: add a Rust sample for Claude Opus 4.6 on Amazon Bedrock

**What this adds.** One Tokio binary that sends a greeting to Claude Opus 4.6 over Amazon Bedrock's `bedrock-runtime` endpoint, using the Anthropic Rust SDK. The Bedrock client comes from the module `anthropic::platforms::bedrock`.

```rust
use anthropic::{
    platforms::bedrock,
    types::messages::{MessageCreateParams, MessageParam},
};

#[tokio::main]
async fn main() -> anthropic::Result<()> {
    let client = bedrock::ClientBuilder::from_env()
        .region("us-west-2")
        .default_header("anthropic-version", "bedrock-2023-05-31")
        .build()?;

    let model = "global.anthropic.claude-opus-4-6-v1";
    let question = MessageParam::user("Hello, world");
    let params = MessageCreateParams::builder()
        .model(model)
        .max_tokens(256)
        .messages([question])
        .build();
    let message = client.messages().create(params).await?;
    Ok(())
}
```

**Notes for reviewers**

- Please keep the `default_header` line. Models numbered 4.6 or lower require it, because they don't support API version `2026-10-21` on Bedrock. The latest SDK sends that version by default, and such requests can return a 400 error.
- The hyphen in `anthropic-version` is intentional. Our cURL scripts carry the same value, `bedrock-2023-05-31`, but a raw InvokeModel request holds it in the JSON body under `"anthropic_version"`, with an underscore. Rust sets it as a header.
- The call has three steps: `MessageParam::user` creates the user turn, the builder collects the model, token limit and messages, and `client.messages().create(params)` is awaited.

**Switching routes later.** The `global.` prefix selects global cross-region inference, which routes dynamically to regions with capacity. To use the US regional endpoint (Bedrock's regional endpoints are labelled CRIS), set `model` to `us.anthropic.claude-opus-4-6-v1`. The request code and the header stay as they are. Our PHP and Ruby samples behave alike: their message calls differ between global and US routing only in that model ID.